**`allowedMcpServers` as an exception for a local MCP server**

`allowedMcpServers` is a list in the JSON on the **Claude Code** page of the Enterprise Admin Console. It lets an administrator keep one local (stdio) MCP server running in Claude Code while **Allow local MCP servers** on the **Connectors** page is off. The server goes in as a `serverCommand` entry with its exact command and arguments:

```json
{ "serverCommand": ["node", "/opt/example/mcp-server.js"] }
```

The exception fails when **Allowed plugin MCP servers** on the **Connectors** page is filled in. Claude Code then ignores the JSON list, and the local server doesn't start. The switch itself requires Claude Code 2.1.335 or later.